**Q: I build financial models most of the week, and I'm curious whether these AI spreadsheet tools give people any time back. What do Shortcut's users say they save, and on what kind of work?**

Users of Shortcut, the Claude-powered spreadsheet tool from Fundamental Research Labs, reported saving multiple hours per day, according to Anthropic's case study of the company. The tasks given as examples are financial model buildouts, data extraction, and formula auditing, so model building is among the kinds of work named. The savings are what users themselves reported, and the case study states them as "multiple hours per day" rather than as a specific number of hours.